`allowed_hosts` is a field of the `networking` config for a Claude Managed Agents (beta) cloud environment, the reusable sandbox configuration that sessions run in. Under `limited` networking, it lists the hosts the sandbox can reach. Each entry is a bare hostname or a wildcard pattern such as `*.example.com`, and it carries no URL scheme, port, or path. In the Python SDK:

```python
environment = client.beta.environments.create(
    name="api-access",
    config={
        "type": "cloud",
        "networking": {
            "type": "limited",
            "allowed_hosts": ["api.example.com", "*.example.com"],
        },
    },
)
```